# Where Claude for M365 data sits during and after a store swap on Windows

A store swap is the repair that IT administrators apply when a Microsoft 365 update opens the Claude for M365 add-in on empty storage. The current store's folders are renamed with `.bak`, and copies of the earlier store take their place. From then on the user's data is divided. The copied folders contain the earlier chats and skills and receive everything the user creates afterward. The `.bak` folders contain the chats and skills made between the update and the swap.

Undoing the swap moves the copied folders out of the Office folder. The add-in then loses the earlier chats and skills, together with those the user created or changed while the swap was active. That work cannot always be put back, so the user should first download the transcripts they need and save each skill to claude.ai, where it remains.

The moved folders are a copy of the earlier store and the only copy of work done during the swap: chats, skills, connector tokens and Claude's memory notes, and in Outlook the learned writing style, draft preferences and scratchpad. A downloaded transcript does not back up the memory notes or those Outlook items. Handle the folders as a secret. Signing out removes nothing from them, and they should be deleted only once the user confirms that nothing inside is needed.

Whether a moved store can return depends on its format. If a `.leveldb` folder is among the moved folders, it and any moved `.blob` folder can serve as the earlier store, and every restore step is repeated, because Office can change its folder after an update. A moved folder named exactly `https_pivot.claude.ai_0` is in the newer format, which the restore steps cannot restore, so it must not be copied in.